After a newspaper's platform team pointed its OAuth discovery documents at a tunnel address, reporters could enter their passwords, but Claude refused to complete the sign-in to the photo-archive MCP server.

The team had published split metadata, the method in Claude Enterprise that lists one hostname for browsers and an MCP tunnel hostname for Claude. It changes `issuer` to the route's tunnel hostname, which calls for three checks:

- Any `iss` value (RFC 9207) in the redirect after sign-in must match the new `issuer` exactly, or Claude refuses the sign-in.
- If the authorization server writes `issuer` into its tokens, the MCP server has to accept the old value and the new one.
- Every other application that validates `issuer` needs review.

If the authorization server adds its own issuer to the redirect, as Keycloak does, the **Tunnel OAuth configuration** connector setting is the method to choose.